**`ContextPropagators.create(...)` in a code-built `OpenTelemetrySdk`**

`ContextPropagators.create(W3CTraceContextPropagator.getInstance())` wraps the W3C trace context propagator so that `.setPropagators(...)` can register it. A propagator writes trace context into request headers. The Anthropic Java SDK tracing setup includes this line because OpenTelemetry for Java registers no propagator when the `OpenTelemetrySdk` is assembled in code. `tracerProvider` below is a tracer provider built beforehand.

```java
OpenTelemetrySdk.builder()
    .setTracerProvider(tracerProvider)
    .setPropagators(ContextPropagators.create(W3CTraceContextPropagator.getInstance()))
    .buildAndRegisterGlobal();
```